`anthropic.BetaManagedAgentsStreamSessionEventsUnion` is the Go SDK type of every item read from a Claude Managed Agents session event stream. Calling `AsAny()` on it yields the concrete event, which a type switch can then route. Available cases include agent messages, agent tool use, idle status, session errors and termination, all with beta-prefixed type names.

```go
current := stream.Current()
switch current.AsAny().(type) {
case anthropic.BetaManagedAgentsAgentMessageEvent:
case anthropic.BetaManagedAgentsAgentToolUseEvent:
case anthropic.BetaManagedAgentsSessionStatusIdleEvent:
case anthropic.BetaManagedAgentsSessionErrorEvent:
case anthropic.BetaManagedAgentsSessionStatusTerminatedEvent:
}
```